Claude API version `2023-06-01` requires `temperature` to lie between 0.0 and 1.0; an invalid value such as 1.5 returns a 400 validation error. Some models reject the parameter altogether with a 400: Claude Opus 5.6, Claude Sonnet 5.6, Claude Opus 5.5, Claude Opus 5, Fable 5/5.1/5.2, Opus 4.8 and Opus 4.7 (Claude Sonnet 5.6 can accept a default value before version `2026-10-21`). On version `2026-10-21`, every model rejects any `temperature`.